The prospect-intake skill in Anthropic's Claude for Financial Advisors plugin changes what "Prospect Summary" and "What-to-Expect Memo" refer to once its compliance step is complete: from then on they mean the redrafts that /compliance wrote. When Claude hands the documents back, lists them for attaching or offers to send them, it is told to name `prospect-summary-compliance-redraft.md` and `what-to-expect-compliance-redraft.md`, never the original drafts. Any file list shown to the advisor must say which file goes to the prospect, since an undifferentiated list is how the pre-compliance draft gets sent by mistake.